An engineer at a veterinary clinic chain has a private key, a login URL and a client name from the scheduling vendor, and needs to know where each goes so that Claude can read appointments.

In the Claude Tag API (beta, Claude Enterprise only), these belong in the `auth` object of an `oauth2_jwt_bearer` Bundle credential, a type that swaps a signed JSON Web Token (JWT) for an access token. Four fields are required:

- `private_key`: the secret, an RSA private key in PEM format, unencrypted.
- `token_endpoint`: an HTTPS URL without an IP address, username, query or fragment.
- `issuer`: the JWT's `iss` claim.
- `audience`: the JWT's `aud` claim.

Three more are optional. `subject` fills the `sub` claim, `scope` fills the `scope` claim, and `jwt_lifetime_seconds` is an integer for how long the JWT stays valid, 300 when omitted.